Which kind of organization owns the list? That question comes first when preparing to manage an IP allowlist over the Claude Admin API (beta). If the answer is Claude Enterprise, the primary owner goes to claude.ai and creates a key that is limited to that one organization's list, called an Enterprise Admin API key. If the answer is Claude Console, the choice is among the Admin API credentials. An individual Console account is not yet an organization, so setting one up precedes everything else.